While reading chat logs, a support engineer at a software firm finds messages ending in strings of gibberish and others made of long encoded blocks. She wonders whether these are glitches or attempts to steer the company's AI agent. Anthropic's guide "Zero Trust for AI Agents" describes such inputs under direct prompt injection, in which attackers craft inputs that override system instructions. Its listed techniques are explicit instruction overrides, encoding schemes like Base64 or hexadecimal used to bypass filters, and adversarial suffixes, which appear meaningless to humans but influence model outputs. The odd messages in her logs resemble the last two. The guide also cites research showing that algorithmic approaches can achieve 100% attack success rates with prompts that transfer across multiple model families.